An airline's tooling team runs one Claude Enterprise MCP tunnel from two clusters, each with its own certificate authority (CA). Both of the tunnel's two CA slots are in use, and a replacement needs a free one.

Room comes from removing an install. Pick the one whose CA has expired or will expire first, and remove any hosts you added to it before removing the install itself. When it can return depends on the remaining CA:

- If that other CA needs no replacement, add the install back and you are done.
- If it does, wait until the replacement procedure's last step is finished, because the returning install's new CA would take the slot the procedure needs.

To bring it back, add the cluster again, or each host, and don't reuse a revoked CA. Both airline CAs are due, so the removed cluster stays out until the end.